**I'm an admin in one subsidiary. Can my own key use `organization_ids[]` to compare our Claude spend with a sister organization's?**

It can't. In the beta Usage and Cost Analytics API, `organization_ids[]` and `group_by[]=organization_id` are reserved for a parent organization's key, a `read:analytics` key created at the parent level. Whoever holds that key can run the comparison. `organization_ids[]` narrows the report to the child organizations whose IDs are listed, and `group_by[]=organization_id` breaks the result into separate rows per child, where the default would sum them. Both parameters work on the usage endpoint and the cost endpoint.

The IDs need checking first: an ID that doesn't belong to one of the parent's child organizations simply matches nothing.